Lena maintains a thin HTTP wrapper that her team uses for administrative calls to Claude. She is adding a function that toggles organization activity capture and has to decide which Anthropic-specific headers the function signature should expose.

For the Claude API's Update Compliance Settings endpoint, `POST /v1/organizations/compliance_settings` (beta), two headers are listed, and both are optional:

- `anthropic-version`, a string.
- `anthropic-beta`, an array of `AnthropicBeta` values.

She can model both as optional arguments, one single-valued and one a list. The curl example for enabling the Compliance API sends the version header and leaves the beta header out:

```bash
-H 'anthropic-version: 2026-10-21'
```

That example also sends `Content-Type: application/json` and `Authorization: Bearer $ANTHROPIC_API_KEY`, so her wrapper includes those two alongside the optional pair.